**Usage credits spent on pull request approvals**

An organization using the Claude Approvals public beta on a Team or Enterprise plan can see its usage credits charged after a pull request is opened. One source of such a charge is a model call made to answer a question about the change, for example when the pull request arrives ready for review and edits a file that a policy rule matches. The thing being run is the classifier that the rule names, and every classifier run involving a model call is billed that way.